**Q: The usage report that my PHP billing script calls is now labelled legacy. When did that happen, and is there something newer?**

That happened in version 1.2.0 of the Anthropic PHP SDK, released on 2026-10-23. It added usage and cost reports by dimension and, in the same change, marked the older reports as legacy. The reports by dimension are the newer option, and they need 1.2.0 or later.

One other feature shipped in 1.2.0: support for message threads. An upgrade made for the new reports therefore also brings message threads to your PHP project.